Priya edits a trade magazine. She is tired of reminding Claude about headline style, and she also wants a way to kick off her full pre-publication review on demand.

Both belong in a Claude plugin as skills. A plugin is a group of files that teaches Claude a job, and skills are the knowledge and workflows inside it that shape how Claude works. Their size varies widely: the headline rule can be a few lines describing a formatting preference, while the review can be a detailed methodology or a structured workflow.

A skill comes into play in two ways. Claude reads each skill's description and draws on the skill when it matches what Priya is working on. She can also invoke one directly by typing `/` in her prompt and choosing it from the slash menu. Plugins are available on all paid Claude plans.